Colorize Photos is a plugin in the Claude marketplace for adding color to black and white pictures. It works on photos held in a user's MegaScenes library. The listing names four kinds of images it handles: family photos, old portraits, weddings and places. It also states that the colorized versions keep "the same composition and the same people" as the originals.